**"Get GKE to serve both APIs"**

This opening step of the self-hosted Claude Managed Agents move makes Agent Sandbox `v1beta1` available alongside `v1alpha1`. Clusters below 1.36.3-gke.1767000 are upgraded to that version or a later 1.36 version; GKE can't return to 1.35, which rollback to release 0.16.0 or earlier needs. Proceed as soon as the following returns without error, and retry if a `conversion webhook` error shows up in the first few minutes:

```bash
kubectl -n cma get sandboxes.v1beta1.agents.x-k8s.io,sandboxclaims.v1beta1.extensions.agents.x-k8s.io,sandboxtemplates.v1beta1.extensions.agents.x-k8s.io,sandboxwarmpools.v1beta1.extensions.agents.x-k8s.io
```